**`ZOOM_VIDEO_SDK_KEY` and `ZOOM_VIDEO_SDK_SECRET`**

`ZOOM_VIDEO_SDK_KEY` and `ZOOM_VIDEO_SDK_SECRET` are the two `.env` keys marked as required for the Zoom UI Toolkit (Video SDK). The listing comes from the ui-toolkit skill of the partner-built Zoom plugin, a Claude plugin for planning, building and debugging Zoom integrations that is kept in Anthropic's knowledge-work-plugins GitHub repository. The first key is the Video SDK identity for token generation. The second is used for server-side token/signature generation.

```
ZOOM_VIDEO_SDK_KEY
ZOOM_VIDEO_SDK_SECRET
```